# Questions teams ask when planning a Claude Fable 5.2 rollout

**Is pointing our code at the new model the whole job?**
No. Coming from Claude Fable 5.1, the ID swap comes first, and a five-part review comes after it: edits to conversation history, switches between models, the computer use tool, the advisor model, and a fresh run of your evals.

**We plan to route some turns back to Claude Fable 5.1 during the rollout. Is that a problem?**
It can cost you reasoning. Only a minority of models can read the thinking blocks that Claude Fable 5.2 generates, and Claude Fable 5.1 isn't among them. When a conversation returns to it, the blocks are dropped and you get no error. List every path by which your router or fallback moves a conversation to a different model, then check which of those paths preserve the reasoning.

**Our agent uses the advisor tool. Can the advisor stay as it is?**
Only if its `model` is already `claude-fable-5-2` or `claude-mythos-5-2`. Those are the two advisors that work when Claude Fable 5.2 is the executor, meaning the model carrying out the task. The Mythos option is open only to organizations verified through Anthropic's verification programs, such as the Cyber Verification Program.

**Which effort level should we test?**
Several. Adaptive thinking is always on in Claude Fable 5.2, and the effort parameter controls how deeply it thinks. Your eval rerun should include an effort sweep, that is, the same evals repeated at different effort levels. Make `high` the starting point, since that is the default for Claude Fable 5.2.